"Pods are ready and the log says authenticated, so we're done." A developer at a university library is about to close the ticket for a catalog search tool that staff will use from claude.ai, delivered through a Claude Enterprise MCP tunnel that he deployed with Helm.

His evidence covers less than he thinks. The `relay authenticated` line in the `tunnel-client` log shows that Anthropic accepted the connect token. It doesn't establish that the tunnel's domain is right or that the certificate is correct.

Only a real tool call proves those two things. Once an Owner has added the catalog's MCP server as a custom connector, a member of the organization clicks **Connect** on it and asks Claude to use one of its tools. The developer then looks in the `mcp-proxy` log for `request completed` with status `200` or `202`.